`client.Organization.Workspaces.Archive` archives a workspace in the Anthropic Go SDK. It accepts a context and a `workspaceID` string, sends POST /v1/organizations/workspaces/{workspace_id}/archive, and returns `(*anthropic.Workspace, error)`. It is one of five methods on the `client.Organization.Workspaces` service, next to `New`, `Get`, `Update` and `List`. That service has no `Delete` method.

```go
client.Organization.Workspaces.Archive(ctx context.Context, workspaceID string) (*anthropic.Workspace, error)
```